**The starting permission choice doesn't stick**

Mei, a platform engineer, configured how Claude Code should handle permissions by default, yet on a shared build host her choice has no effect. She has rechecked the spelling in her settings twice.

The cause is an environment variable. Claude Code ignores the `permissions.defaultMode` setting while `CLAUDE_CODE_SUBPROCESS_ENV_SCRUB` is set. It reports this in one of two wordings:

```
defaultMode ignored · CLAUDE_CODE_SUBPROCESS_ENV_SCRUB set
permissions.defaultMode doesn't apply while CLAUDE_CODE_SUBPROCESS_ENV_SCRUB is set
```

Changing the value of `permissions.defaultMode` won't help as long as the variable remains set in the environment where Claude Code runs. Mei finds that the host's startup script sets it, and she asks the script's owner whether the variable needs to stay.